`matter.md` is the per-matter file that the `cease-desist` skill in Anthropic's claude-for-legal ip-legal plugin loads when matter workspaces are enabled. It carries matter-specific overrides, for example a posture override or an approver override. The skill writes its outputs to the active matter's folder:

```
~/.claude/plugins/config/claude-for-legal/ip-legal/matters/<matter-slug>/
```

Claude is also instructed never to read another matter's files unless `Cross-matter context` is `on`.